Choppy prose from Claude Fable 5.2 can be a sign that the prompt contains a hard writing constraint, for example "one instruction per sentence, in 20 words or fewer." The model adheres closely to constraints like that. Before inserting system prompt text meant to make final reports easier to follow, a developer migrating to Claude Fable 5.2 should clear out the writing style rules that have outlived their use.